**I always assumed "Automation" and "Agency" were two words for the same thing, since the AI does the work either way. Why does Claude Academy list them separately?**

They differ in what you give the AI. In Claude Academy's "AI Fluency: Framework & Foundations" course, Automation has the AI complete specific tasks based on your instructions, so your input is the task itself. Under Agency, you establish the AI's knowledge and behavior patterns rather than just giving it specific tasks, and it then works independently on your behalf. To tell them apart, look at your own contribution: instructions for a particular task point to Automation, while configuring what the AI knows and how it behaves points to Agency.